**Parsing a page of telemetry destinations**

Code that handles a page of telemetry destinations from the Claude API needs two things: the destinations themselves and a way to tell whether more remain. The destinations arrive as BetaTelemetryDestination objects in an array sorted with the newest at the front, and the continuation arrives as a string cursor or as null when nothing follows. In the response of the beta List Telemetry Destinations endpoint (`GET /v1/organizations/telemetry_destinations`), the array is named `data` and the cursor is named `next_page`.